Appending a mid-conversation system message (a `role: "system"` message added partway through a conversation) after the latest `user` turn lets a Claude Fable 5.2 application require one specific tool call on the current turn. The message has three parts: the tool's name, a statement that the call is required for this turn, and a direction to open the response with it. Earlier turns aren't touched, which keeps their thinking blocks and prompt cache hits valid. The technique applies only on platforms where these messages are available.